`inferenceProvider` is a configuration key to check when Claude Desktop on third-party (3P) shows the standard claude.ai sign-in screen instead of the home screen. That screen appears when the key is missing or its name is misspelled. It also appears when the key's value isn't one the app recognizes and that value is set in the local configuration file or in Windows policy under `HKCU`. An unrecognized value in a macOS configuration profile, in Windows policy under `HKLM`, or in the root-owned policy file on Linux produces a configuration error instead.